**Where Authorization Server refresh token rules come from in MCP**

Someone operating an Authorization Server for a Model Context Protocol (MCP) deployment finds guidance on refresh token issuance in the OAuth and OpenID Connect (OIDC) specs. Such guidance can vary, so MCP's refresh token proposal deferred to those specs instead of supplying its own. That proposal, SEP-2207 (OIDC-Flavored Refresh Token Guidance, created 2026-02-04), lists guidance for Authorization Servers among the alternative approaches that it turned down.